**Resumption tokens in the beta Claude Messages API: only on `pause_turn`?**

No. Three `stop_details` types share the same `resumption` field: `pause_turn` (the server paused the turn), `max_tokens` (the response reached `max_tokens`) and `server_timeout` (the response reached the server timeout). The field says whether that stop has a token, which is an opaque value for continuing the turn.

Read `resumption.type` before looking for a token. With `"available"`, a `token` string comes along. With `"unavailable"`, the stop has no token. Two example `stop_details` values:

```json
{"type": "max_tokens", "resumption": {"type": "available", "token": "..."}}
```

```json
{"type": "server_timeout", "resumption": {"type": "unavailable"}}
```

A refusal has its own `resumption` field, where the token variant is `available_on_other_model`.